To count as complete in content, an Excel data pack needs market analysis that provides context, compelling investment highlights and an executive summary that is "clear, concise, and impactful". It also needs clearly stated assumptions, documented normalization adjustments, comprehensive operating metrics and all three financial statements, abbreviated IS, BS and CF (income statement, balance sheet, cash flow). These are the Content Completeness items in the final delivery checklist of datapack-builder, a skill in the investment-banking plugin of Anthropic's financial-services GitHub repository.